Consider a cleanup script that tries to delete a resource through the Compliance API while the resource's current state conflicts with the request, for example because child resources are attached. The script should resolve the conflict, in this example by detaching the children, and retry afterward instead of repeating the call right away. The status code that marks such a conflict with current state is 409 Conflict.